**Oops, I opened a Claude Managed Agents session and left one uploaded file out. Must I throw the session away and create another? I'm in Go.**

Keep the session. The Anthropic Go SDK attaches an uploaded file to a session that is already open through `client.Beta.Sessions.Resources.Add`. Pass the context, the session ID and an `anthropic.BetaSessionResourceAddParams`. The file's ID sits one level down, in the `BetaManagedAgentsFileResourceParams` field. Here `file` is the value returned earlier by `client.Beta.Files.Upload`. The call returns the new resource and an error.

```go
resource, err := client.Beta.Sessions.Resources.Add(ctx, session.ID, anthropic.BetaSessionResourceAddParams{
    BetaManagedAgentsFileResourceParams: anthropic.BetaManagedAgentsFileResourceParams{
        FileID: file.ID,
    },
})
if err != nil {
    panic(err)
}
fmt.Println(resource.ID)
```